Before sprint planning, an engineering manager wants to know how big the job is: how many distinct calls would a complete wrapper for Zoom's quality product have to cover? The Quality Management reference in the Zoom plugin, found in Anthropic's knowledge-work-plugins repository, gives the count for the Zoom Quality Management API. It lists 6 endpoint operations across 5 path templates, grouped under 2 tags. The tags are the groupings Evaluations and Interactions, with 3 operations each.

Every path begins with `/qm/`:

```
/qm/automated_evaluations
/qm/evaluation
/qm/evaluation/{evaluationId}
/qm/interactions
/qm/interactions/{interactionId}
```

Operations outnumber paths by one because `/qm/interactions` appears twice, once with GET to list interactions and once with POST to add an interaction. The manager can plan for six operations, three per tag.